A site reliability engineer new to the claude-tag-oncall plugin for Claude Tag opens `references/charts.md` hoping to copy a ready-made query for traffic through her team's proxy. She finds none.

That absence is deliberate. The spec for the ingress/egress graph, the chart of traffic in and out at a boundary, fixes only the picture. The queries come from the responder's own tools. The reference names examples: the cloud provider's quota and flow metrics, the proxy's byte counters and the load balancer's logs.

For her proxy question, the numbers would come from something like its byte counters. The spec then governs how they are drawn, for example inbound and outbound traffic on one panel in the same units. The file as a whole covers chart shapes only, and the data comes from whatever the session can read.